**Our organization isn't on Claude Enterprise. Can we still switch on Inference hooks, and is it something Anthropic runs for us?**

No on both counts. Inference hooks are available only to Claude Enterprise organizations, and the decision-making piece is yours to build. An Inference hooks integration is an AI security server: an HTTPS service that you write and host, and that Anthropic calls.

The direction of traffic is the reverse of an ordinary API client. For each governed request, Anthropic sends your server a signed `POST` that carries the conversation transcript, and your server replies with a verdict, either allow or deny. When file checks are turned on, the server receives a file frame in the same way.